Incremental text worked on the first connection to a Claude Managed Agents (beta) session, then vanished after the reconnect code opened a new stream. Finished `agent.message` events still arrive, but `event_start` and `event_delta`, the two events that preview text during generation, are gone. One explanation is that the new request left out the opt-in. The session does not hold that choice on behalf of its streams, so every connection that wants previews must ask for them itself. The query parameter to add on each one is `event_deltas[]`.